The maintainer of a crossword-construction tool keeps a wiki table of every Claude feature the tool uses, with one column labeled "data handling." He is adding a row for the one-line updates that stream while Claude works out a grid, and a single yes or no does not fit.

Those updates are thinking titles, a beta feature of the Messages API, and their status has two parts:

| Item | Status |
| --- | --- |
| Zero data retention | Eligible, with restrictions that apply to Covered Models |
| HIPAA | Not eligible |

Both rows apply to `/v1/messages` requests that use `display: "titles"`. Eligibility for zero data retention does not imply HIPAA eligibility here. The HIPAA row also has a visible effect: when a HIPAA-enabled organization sends the `thinking-display-titles-2026-12-01` beta header, the request returns a 400 error. He splits his column in two and records each status separately.